Yusuf's orchestrator launches dozens of helper agents, and each one downloads the same tool catalog from every server. He wants to store the catalogs once but does not know whether they are safe to reuse or when they go stale.

Two complementary Model Context Protocol (MCP) proposals answer those questions. SEP-2567 (created 2026-03-11, status Final) removes the session as a source of variation, so the results of `tools/list`, `resources/list` and `prompts/list` become a stable thing to cache. SEP-2549 covers timing: it defines a server-advertised TTL (time to live) on list responses and the interaction with `notifications/*/list_changed`, which together govern how long to cache and when to invalidate. Yusuf can share cached lists across what used to be session boundaries and follow SEP-2549 for refreshing them. Lists can still differ by the request's authorization and can change after a deployment or a change of scopes.